Devon, a QA engineer, has Claude click through a throwaway test site he built himself, filled with dummy data. He wants the run to go without interruptions and remembers an option once called "Act without asking."

In Claude in Chrome (paid plans only), that option is now "Skip all approvals," or Skip, chosen from the drop-down menu on the chat input. Claude doesn't pause to ask in this mode, and nothing checks its actions automatically. The exception is a connector tool Devon has set to "Always ask," which Claude is built to ask about before each use.

Skip should be used only when he completely trusts every action, connector, file, and app involved in the task. If the run touches anything he can't vouch for, "Automatically approve" also keeps working without constant prompts but still reviews every action before it happens.